**Q: I run a small company and worry that automating replies would make us feel cold. Has any Vambe customer talked about that?**

One has. Aki KB, a Chilean storage rental company, uses Vambe, the Claude-powered conversational AI platform for WhatsApp and Instagram sales. According to the Claude Platform case study on Vambe, Aki KB's response times dropped from two to three hours to seconds. Its team described the same worry: "One of our biggest fears was losing our personal touch—we've always been known for that." They went on: "That's why it was so important to find the right mix between technology and human service, and Vambe delivers that perfectly."